Carlos is building a maintenance bot for his company's repositories. His to-do list includes writing helpers to open files, save changes, execute commands, and look things up online. His lead adds a worry: looking at files without asking is fine, but some actions should wait for approval.

Two Claude Code capabilities in the Claude Agent SDK, which is programmable in Python and TypeScript, address this list. The built-in tools already read, write, and edit files, run commands, and search the web, so Carlos does not have to write those helpers. Permissions answer the lead's concern, because they control which tools run automatically and which ones need approval. Carlos can use permissions to let the file-reading tool run on its own while requiring approval before the bot runs a command.